The internal-comms skill, an example on Anthropic's Agent Skills page of a folder of instructions that Claude uses to write internal communications, names four guideline files in its `examples/` directory. Its SKILL.md pairs each one with a use:

```markdown
- `examples/3p-updates.md` - For Progress/Plans/Problems team updates
- `examples/company-newsletter.md` - For company-wide newsletters
- `examples/faq-answers.md` - For answering frequently asked questions
- `examples/general-comms.md` - For anything else that doesn't explicitly match one of the above
```

The first three files each cover a specific type of communication, and the fourth covers the remainder.